From roughly 10% to roughly 70%, then 94%, then 97%: those four accuracy figures trace how a 10-category insurance ticket classifier improved over 68 test tickets. The first is random guessing and the second a simple prompt. The jump to 94% came from placing retrieved, similar training tickets in the prompt as examples, a technique called retrieval-augmented generation (RAG). The last three points came from also asking Claude to reason before answering, known as chain-of-thought prompting. These results appear in the Claude Cookbook guide "Classification with Claude" (May 19, 2024), a Python notebook configured for `claude-haiku-5-5`.